Ten tools, split evenly between two name prefixes, are listed for AI assistants working with the Monk Finance Platform. Five start with `get_`: `get_customer`, `get_invoice`, `get_invoice_conversation`, `get_customer_by_stripe_id` and `get_customer_activity`. The other five start with `list_`: `list_ar_conversations`, `list_customer_balances`, `list_customers`, `list_invoices` and `list_organizations`. All ten belong to the Monk MCP server, as shown on its page in the Claude marketplace.